An architecture firm's drafting assistant runs on Claude Managed Agents through Claude Platform on AWS. While tidying up, a developer notices that the AWS record shows a webhook change from Tuesday but no trace of the other agent activity that day.

The split comes from how AWS CloudTrail classifies these operations. Claude Managed Agents operations are Data events, which need explicit data event logging configuration and bring additional CloudTrail charges. Vault and webhook operations are the two exceptions. They are Management events, which CloudTrail logs by default, so the webhook change appeared with no setup.

Five more operation types are Management events logged by default: workspace, external key, telemetry destination, compliance, and rate limit increase request operations. To see the rest of the Managed Agents activity, the developer configures data event logging in CloudTrail.